**Where connector files are saved, and how local files are sent**

Files offered by a connector land in a `connector-downloads` folder under `~/.claude/projects`, a capability that Claude Code gained in 2.1.354. That release also let users send local files to any connector that supports receiving them, with Claude asking permission ahead of the first file for each one. Runs with `-p` are excluded from both; the desktop app, VS Code and the terminal are covered. For Team and Enterprise organizations, the prerequisite is that an owner enables File transfers.